**Worked example: a phone agent for appointment calls**

Suppose a business owner who uses GoHighLevel wants an AI agent to handle appointment calls. The owner has installed AI Agents for GoHighLevel, the MakeBox plugin from the Claude plugin marketplace. Four of the plugin's skills map onto the owner's requests.

*"Create a phone agent."* This is work for `create-ai-agent`, and the matching type is a Voice AI phone agent. The skill could also have produced an Agent Studio agent or a Conversation AI bot for SMS, web chat, WhatsApp, Instagram, Facebook or email. In every case the agent is created switched off or in suggestion mode.

*"Let it book appointments and transfer calls."* Both are actions that `set-agent-actions` can give an agent. Others include handing over to a person, starting a workflow, sending a text and automatic follow-ups. Should the owner later want the booking action altered, the same skill changes actions an agent already has.

*"It should answer only in working hours, and not on days off."* Here `set-agent-hours` applies, since it sets when an agent may answer or follow up. Besides working hours and days off, it covers the message used outside hours, pauses after a person writes, and the time zone.

*"Go live."* The last request goes to `switch-agent-mode`, which first checks that the agent is ready to talk to customers. On, off and suggestion mode are the three settings it can apply.